**The "Customize" button on an installed plugin in Claude Cowork**

The "Customize" button appears in the upper right corner while viewing an installed plugin, and in Claude Cowork it starts the process of tailoring that plugin to a workflow. Clicking it opens a new Cowork task with a prompt asking Claude to customize the chosen plugin. Clicking "Let's go" then begins the work with Claude on adjusting the plugin's skills and connectors.